/MD, shown in Visual Studio as Multi-threaded DLL, is the option that the Zoom plugin's Build Errors Guide picks for Release builds of a Zoom Video SDK for Windows project. Its counterpart for Debug builds is /MDd, labelled Multi-threaded Debug DLL. A developer selects the matching value for each configuration in one project setting, reached through C/C++ → Code Generation → Runtime Library.